Marcus teaches a business course and wants a model to explain why a company's sales moved. His PDFs contain only numbers, and he wonders what an answer about causes can rest on.

The sample output of the Claude Cookbook recipe "Using Haiku as a sub-agent" (published March 13, 2024) shows one such case. A Claude Haiku 5.5 sub-agent, a model call that extracts information from an earnings PDF, handled Apple's Q2 FY2023 statements. It noted that the PDF held condensed consolidated financial statements with no Management's Discussion and Analysis (MD&A), the section that typically explains the drivers of sales changes. It stated that the qualitative factors cited by management were "not available in this document". Its key-contributor analysis rested on the reported figures, calling Mac's 31.3% decline the largest driver of the overall drop. Marcus can follow the recipe, and for management's reasons he needs a document that includes MD&A.